# Decision guide: renaming or archiving a workspace on Claude Platform on AWS

A project has ended and its workspace, `wrkspc_01AbCdEf23GhIj`, should be archived, while a neighboring workspace needs a clearer name. Three tools on Claude Platform on AWS can rename, archive, and create workspaces.

**You are already in the AWS Console.** Use its **Workspaces** page.

**You are scripting the cleanup.** Call the Admin API workspace endpoints. List operates on the organization, as create does, so it can enumerate candidates without a workspace ID. Get, update, and archive read the ID from the URL path. The `anthropic-workspace-id` header that inference and resource calls carry isn't required on any of these endpoints.

**You are in the Claude Console.** Its **Workspaces** page offers these actions only to the Admin role. Your role is the one you selected at sign-in:

- **Developer** has read access to usage, cost, and rate limit information.
- **Admin** reaches every page and setting that the Console provides for Claude Platform on AWS.

Choosing Admin doesn't override IAM. On **Workspaces**, as on pages like **Agents** and **Credential vaults**, your principal's IAM policies settle what you can view and manage under either role.

Before handing someone Admin for a rename, consider what else comes with it. The role opens the **Logs** page, the **Compliance** page that turns on the Compliance API, and, for organizations with an active private offer, the **HIPAA compliance** card. It also permits registering AWS KMS keys, requesting higher rate limits, and setting monthly spend limits.